# Flashcards: Enterprise Frontier Safeguards basics

These cards cover Enterprise Frontier Safeguards (EFS) on Claude Platform. PHI means protected health information, and BAA means a Business Associate Agreement with Anthropic.

**Card 1: Release status and terms.** EFS is in beta. It is available under the customer's agreement with Anthropic, for instance the Commercial Terms of Service, the Service Specific Terms and the Internal use only terms.

**Card 2: Where setup happens, and its parts.** Setup takes place in the Claude Console: get access, add buckets and encryption keys, enable EFS for a workspace, optionally set a policy for new workspaces, and check the result.

**Card 3: Anthropic's fee.** There is none. Storage, reads, writes, key operations and any applicable network transfer appear on the cloud provider's bill.

**Card 4: PHI in an EFS workspace under a BAA.** It is not allowed. EFS isn't HIPAA-eligible and falls outside the BAA. Accepting the terms grants access only to organizations that process no PHI, whether or not a BAA exists.

**Card 5: PHI in a neighboring workspace with EFS off.** That separation is too small. Anthropic's no-PHI record, kept after a customer confirms in the Verification Portal that an organization doesn't process PHI, covers the entire organization. PHI workloads go in an organization that doesn't get EFS.

**Card 6: Which organization that is.** It is a separate one with HIPAA readiness turned on, with one exception. When BAA coverage relies on Legacy Zero Data Retention (ZDR), the workloads run in the Legacy ZDR workspace, in an organization without the no-PHI record. The HIPAA Implementation Guide at trust.anthropic.com/resources helps determine what the BAA covers.